# One request body, two outcomes

An agent in Claude Managed Agents (beta) stores its delegation settings in a `multiagent` block. The effect of updating that block depends on the type the agent has when the update arrives. Consider this body:

```json
{
  "multiagent": {
    "type": "multiagent_20261001",
    "workflows": { "type": "disabled" }
  }
}
```

Suppose it is sent to two agents. Each lists two subagents and has an advisor, a model that the primary thread consults for guidance.

**The first agent is already on `multiagent_20261001`.** Workflow runs are turned off and nothing else moves. The subagent list and the advisor keep their stored values, because on this type an update touches only the settings it names.

**The second agent is on `coordinator`.** The update is a change of type, and it replaces the block in full. Each setting that isn't named takes its default. `subagents.predefined_agents` becomes empty, so both subagents are gone. `advisor` becomes disabled. `subagents.inline_agents` becomes enabled, so the agent may now define subagents itself. `workflows` would have been enabled too, had the body not disabled it.

The two rules call for opposite habits. When changing the type, send everything worth keeping. After the change, state anything to be removed: the first agent loses its advisor only through `"advisor": {"type": "disabled"}`, never through omission.

Checking the second agent's result needs a new session. The move to `multiagent_20261001` doesn't alter sessions that already exist, so an older session that still delegates normally says nothing about the stored block.

The `multiagent_20261001` type and advisor models aren't available on Amazon Bedrock.